A city transit analyst finds that the first version of her monthly ridership write-up usually has gaps, and that a second or third pass fixes them. She wants Claude to make those passes in a set way.

Pattern 3 in Anthropic's "The Complete Guide to Building Skills for Claude," iterative refinement, is for when output quality improves with iteration. Its key techniques are explicit quality criteria, iterative improvement, validation scripts, and knowing when to stop iterating.

The guide's report-generation example starts with an initial draft saved to a temporary file. A quality check runs a validation script, `scripts/check_report.py`, and identifies missing sections, inconsistent formatting and data validation errors. The refinement loop addresses each issue, regenerates affected sections, re-validates, and repeats until a quality threshold is met. Finalization applies formatting, generates a summary and saves the final version.